AWS CloudTrail data events support event-driven alerts for an Amazon S3 Case bucket in Enterprise Frontier Safeguards (beta), with no change to the bucket. Turn them on for `review-cases/`, which holds Safety Cases (Anthropic's requests to investigate messages), and for `review-notices/`, which holds Safety Notices. Then match `PutObject` and `CompleteMultipartUpload` in an Amazon EventBridge rule. One Safety Case file can match several times, since Anthropic can overwrite it, for example at closing. Read `status` in the file each time.